Claude Whiteboards is in beta and has data-control limitations at launch. Organizations with HIPAA-ready configurations can't use it. For organizations that have zero data retention for Claude Code, three points apply: Claude Whiteboards is available in chat and Cowork, it isn't covered by zero data retention, and it isn't available in Claude Code.